**Q: After adding an organization-wide mapping to the Claude Tag gateway sample, what happens to the connection check's control agent, and to agents from other organizations?**

Neither gets in through that mapping. In the Claude Tag custom gateway sample (anthropics/claude-tag-wif-gateway-sample), the `organization_principals` entry matches agents by your organization's subject prefix. The reserved control agent used by the console's connection check is never matched by an organization entry, so it cannot inherit your organization's services. Keep its exact pin in your config.

A token for an agent in any other organization does not match your prefix, and the gateway rejects it with 403. That rejection is what the connection check's wrong-subject probe verifies.